**Q: What does a Rivet Video SDK recording workflow actually cover, and is there anything to recheck after I upgrade?**

In the rivet-sdk skill of the partner-built Zoom plugin (anthropics/knowledge-work-plugins), the Video SDK workflow runs on `VideoSdkClient` and has three parts:

1. Create, list and manage sessions.
2. Manage the recording, BYOS and report endpoints.
3. React to session and recording webhooks.

Upgrades do need a check. One of the risks the skill lists is ignoring recording and BYOS endpoint field changes after upgrades, so the fields used by those endpoints are the ones to review. The scenario's other listed risk is using the wrong credential type, an OAuth client versus the Video SDK key/secret.